An advisor who needs an agenda before a client meeting can ask Claude for a client update. Four kinds of information come back combined: performance, holdings, recent activity and relationship history, arranged as an agenda that includes proposed talking points. By Orion's account, the result rests on data the firm already trusts. This meeting preparation is one use of the Orion plugin, which links Claude with Orion Connect and the Redtail CRM.